A stable listing for a platform does not guarantee that API tracing is supported there. Microsoft Foundry, Amazon Bedrock, Amazon Bedrock (bedrock-runtime), and the Google managed version of Claude Models on Google Cloud are listed as stable but lack it. The Claude API, Claude Platform on AWS, and the Anthropic managed version of Claude Models on Google Cloud are both stable and able to use API tracing. The feature that spans all seven is OpenTelemetry tracing for Claude.